**Camera work in the Zoom Video SDK for Web**

Turning video on and off uses `startVideo(options?)` and `stopVideo()`, and choosing a camera uses `getCameraList()`, `getActiveCamera()` and `switchCamera(cameraId)`. For appearance there are `updateVirtualBackgroundImage(img)`, `mirrorVideo(enable)` and `spotlightVideo(userId)`; `screenshotVideo(userId?)` produces a `Promise<Blob>`. Capabilities are checked with `isSupportHDVideo()`, `isSupportMultipleVideos()`, `isSupportVirtualBackground()`, `getVideoMaxQuality()` and `getMaxRenderableVideos()`. In the Zoom plugin's navigation guide, all of them belong to the `Stream` object.

```js
const stream = client.getMediaStream(); // client is the VideoClient singleton
if (stream.isSupportVirtualBackground()) {
  stream.updateVirtualBackgroundImage(img);
}
```